Outlier and ambiguous tickets expose a weakness in traditional machine learning systems, which frequently misclassify them or default to a catch-all category. Claude can interpret the context and nuance of a support ticket better, thanks to its natural language processing capabilities. The possible benefit for ticket routing is a smaller number of misrouted or unclassified tickets requiring manual intervention. That reduction is described as potential, so it is not a guaranteed result.